Several test runs may be in progress at once when an agent uses async tools on the Claude Messages API, each already answered as running. As one ends, report it with its package name in the text, which can help Claude see which run is meant. A successful run sends its output and omits `status`. A broken run sends the package, the error type and the message, marked `"status": "failed"`. Either way, the vehicle is a second `tool_result` block that repeats the call's `tool_use_id`.

```python
ok = {"type": "tool_result", "tool_use_id": api_call_id,
      "content": "Output of the tests of api:\n227 passed, 1 failed (test_login)"}
bad = {"type": "tool_result", "tool_use_id": web_call_id,
       "content": "web: RuntimeError: The test run was stopped.", "status": "failed"}
```